**Q: There's a ticket in our backlog: "add `inference_geo` to every Claude API call, because the old US-only opt-out was replaced." How urgent is it?**

Keeping your current behavior doesn't require that work. If your organization previously opted out of global routing to keep inference in the US, your workspace was migrated automatically and now has these settings:

- `allowed_inference_geos: ["us"]`, which limits the workspace to US inference
- `default_inference_geo: "us"`, which applies when a request omits `inference_geo`

Every request made with an API key from that workspace keeps running on US-based infrastructure, and no code changes are needed. The data residency requirements that your opt-out covered continue to be enforced, now through the workspace's geo controls.